**How to add the Claude button to your connector's login page**

These steps apply to a remote MCP connector with a published, Verified listing that is adding Claude as a sign-in option. The option is in beta and is set up with an OAuth app in the Claude Console. You need to be able to change your authorization server's login page, even if a vendor hosts it.

1. **Choose the wording.** Six phrases are available:
   * Sign in with Claude
   * Sign up with Claude
   * Continue with Claude
   * Log in with Claude
   * Link your Claude account
   * Link your Claude identity

   The list is the same if you also build the optional page for requests with `idp_hint=claude`, the parameter that Claude sends when a person chooses to sign in with Claude.

2. **Choose light or dark.** The button exists in a light version and a dark version. Both put the Claude logo before the words. Use either one.

3. **Copy the markup.** The Claude buttons page of Anthropic's documentation has the HTML and CSS to copy, along with the colors and the logo file.

4. **Place it beside your other options.** The button goes next to the login methods that your page already offers. This placement is required for any connector that offers signing in with Claude.

5. **Limit it during testing.** A new OAuth app starts in testing, where only its test users can sign in. While that is the case, show the login page's button only to your test users.

6. **Open it up before review.** Once the app's status is **Active**, show the button to everyone, switch to your organization's default workspace in the Claude Console, and submit the sign-in option for review from the app's **Settings** tab under **Connectors**.